An Enterprise Admin API key with `write:members` and `read:members` is what a Claude Enterprise organization should create before any device goes missing, so that the beta sign-out endpoint is ready to call. If no key exists yet, an owner can replace the email lookup and the sign-out request with **Sign out everywhere**, found on the Members page of claude.ai organization settings. That action is unavailable for the owner's own account. Owners end their own sessions from their account settings in claude.ai.